# Questions from SDK integrators about Claude Code directory hooks

**My client adds a repository with `register_repo_root`. How does a hook recognize that?**

The `DirectoryAdded` event fires after the control request adds the directory. A hook group with the matcher `register_repo_root` runs only for that route, and `slash_command` selects `/add-dir` instead. The input holds the common fields plus `directory`, the added path in absolute form, and `source`, which names the route:

```json
{
  "session_id": "abc123",
  "transcript_path": "/Users/.../.claude/projects/.../transcript.jsonl",
  "cwd": "/Users/my-project",
  "hook_event_name": "DirectoryAdded",
  "directory": "/Users/my-other-repo",
  "source": "register_repo_root"
}
```

**Can sandboxed tools reach the directory at that moment?**

Yes. Sandbox and permission state are refreshed before Claude Code fires the event.

**Is the hook command sandboxed too?**

No. Hook commands themselves run unsandboxed.

**Where does the hook's `systemMessage` go?**

For `register_repo_root`, Claude Code writes both `systemMessage` output and failure output to the debug log and nowhere else. The `/add-dir` route differs: if a hook returns a `systemMessage` or fails, Claude reads the message and the failure count, then replies without waiting for another prompt. The user sees just that reply, and the full failure output lands in the debug log.

**Could a `CwdChanged` hook send my client a message or stop a `cd`?**

Neither works. `CwdChanged` runs when a shell command in the main conversation changes the working directory. Its `systemMessage` is a brief terminal notification in interactive sessions and doesn't reach the SDK message stream. The hook can't block the change, and Claude Code discards `continue`, reading only `watchPaths` and `systemMessage` from the JSON output.